A credit-minded analyst cares less about a company's sales than about where its money goes and what it owes. A colleague is building a model with the initiating-coverage skill from Anthropic's financial-services repository, and he asks whether it shows those things for the future or only for the past.

It shows both. In the Excel model from Task 2 (Financial Modeling), the Cash Flow Statement tab covers operating, investing and financing activities, with historical and projected figures. The Balance Sheet tab covers assets, liabilities and equity, also historical and projected. The skill tells Claude to include all line items on both tabs, as part of its rule against simplified or abbreviated versions.

These are two of the model's six essential tabs. He can find them in the file named `[Company]_Financial_Model_[Date].xlsx`, alongside Revenue Model, Income Statement, Scenarios and DCF Inputs.